**`resources/read` and skill activation**

`resources/read` is the Model Context Protocol (MCP) method that serves skill files under the Skills extension, but reading `SKILL.md` with it does not itself activate the skill. To load the skill, the host application routes the read through its skill-loading path. That path verifies the content and applies any required user approval before the skill is loaded into model context.